**Q: Just made my first Claude project and I have a backlog of twenty tasks. Paste them all in now?**

Do two things first. Start by writing project instructions, the brief every thread starts from. Cover points such as which branch to target, how a thread checks its work, and what needs your go-ahead.

Next, send one small piece of the real work, or start one of the threads Claude suggested if it offered any. When that thread finishes, open it to see how it reports back and what it did on its branch. Threads are the parallel workers Claude starts for tasks, so this trial shows wrong assumptions or missing access before the full batch runs. Claude Projects are in public beta on Pro, Max, Ultra, Team, and Enterprise plans.